`name` is the field that identifies an entry in the `configs` array of `agent_toolset_20260401`, the built-in toolset of Claude Managed Agents (beta). Its value is a tool name such as `grep`. A `type` field holding that same value is accepted too, but it is optional. The C# and Go SDKs capitalize the fields as `Configs`, `Name` and `Type`.

```json
{ "name": "grep", "type": "grep", "enabled": false }
```